**Pre-flight questions for customized browser tools**

Before sending a request that changes which browser tools Claude gets, ask four things. Is every key the name of a member of `browser_toolset_20260801`? Does each member's settings object stick to `enabled` and `defer_loading`? Do the enabled members agree on `defer_loading`? Is one member, at minimum, still switched on? A "no" to any question means the Claude API answers with `invalid_request_error`, because these are the conditions it places on the browser use toolset's `configs`.